`ant auth logout --profile admin` revokes the `admin` profile's tokens on the server and deletes its credential from disk. In Claude's `ant` CLI it is the optional last cleanup step, for when you won't need that credential in your next admin session. Switch back to the previously active profile first:

```bash
ant profile activate default
ant auth logout --profile admin
```

Switching alone leaves the admin credential on disk. With no other profile to return to, run `ant auth logout --all`, which keeps `admin` from staying active.